The Admin API can register, check, and attach an Amazon S3 bucket for customer-owned storage, the Enterprise Frontier Safeguards (EFS, beta) feature that keeps a workspace's Sealed Safety Data in the customer's cloud account. It suits scripted setups and organizations that manage many workspaces. Most steps can go through the API, with one exception: the setup file still has to be obtained from the Claude Console.